# Decision guide: which actions send local content to a provider in Claude Desktop on 3P

Claude Desktop on third-party (3P) stores conversations and memory on the device, but several actions pass that content to a provider. Memory here means the short Markdown notes that Claude keeps about the user.

| Action | What is sent | Where it goes |
|---|---|---|
| Claude reads memory in a session | What Claude read, as part of the session | The configured inference provider |
| After-answer check on whether to save to memory (20.24353.0 or later) | The conversation, again | The inference provider |
| Planted-instruction check before a note is saved in the Claude tab (20.12914.0 or later) | The whole note | The inference provider |
| Claude Code in the terminal resumes a Code session | The earlier conversation | The provider that the terminal uses |

**If token use is the concern,** look at the two checks. The after-answer check uses more tokens each time it runs, and turning off memory avoids that. The planted-instruction check counts toward the user's token limit.

**If the question is where the memory files go,** they are kept under `local-agent-mode-sessions/.../memory/memory/`, and the app doesn't sync them to a server. The files themselves leave the device when the user exports them or an administrator copies them.

**If someone wants to continue a Code session in the terminal,** that works for sessions from 3P mode and from standard Claude Desktop, the mode with a claude.ai sign-in. Confirm first which provider the terminal uses, since that provider receives the history.